Stopping regulated or classified material before it reaches Claude can be done by passing each transcript to a data loss prevention (DLP) scanner and rejecting the prompts it flags. A Claude Enterprise organization can also decide on an uploaded file from its Microsoft Purview sensitivity labels (MIP labels), through beta file checks, while **Send file content** stays off and the file itself isn't sent. Both patterns run on the organization's AI security server, an HTTPS service that returns verdicts. The feature that calls this server is Inference hooks, and DLP is how it is most often deployed.